Someone in India who wants to pick a Domino's meal, adjust it and order it while chatting with Claude can do all three inside the same conversation. The tool for this is an ordering MCP (a Model Context Protocol integration) restricted to India. It appears in the Claude marketplace on claude.com under the name Domino's India, with the tagline "Discover, customise, and order your favourite Domino's meals—all without leaving the conversation."